A call center analytics tool scores thousands of recorded conversations. Its developer has two updates for the same scoring job, "half done" and "finished", and knows that they can't share a message. The workaround: append two `user` messages back to back, one update in each.

That doesn't separate them. The Claude API merges consecutive `user` messages, so both updates count as being in the same message. For async tools, where a slow custom tool call gets a running result first and late results afterward, the rule is one result per call in each message, and two results for one call need a response from Claude between them.

The developer has two valid options. Send the first update, get Claude's response, and then send the second. Or join both late outputs into a single `tool_result` block that carries the `status` of the newest.